**A conversation about developer tools and promptable offerings on Claude Platform**

Two engineers were sorting their company's Claude Platform products into promptable and non-promptable offerings, a classification that depends on what end customers (the people who use a product) can do with it.

"Start with the editor plug-in," said Mara. "It only deals with software."

"It's a coding assistant, which is a typical promptable offering," Devin said. "Customers describe any feature, fix, or script, and they get back code and explanations."

"The gateway, then. We add almost nothing there. We forward requests."

"Forwarding is the reason it's promptable. With a model gateway or resold API access, end customers send their own prompts and Claude's responses are passed through to them."

Mara moved to the third product. "In the workflow studio, customers assemble their own agents. We never write what those agents are told."

"The customers write it," Devin replied. "An agent or app builder is promptable because end customers write instructions for agents of their own and get back whatever those agents produce."

"So I can match each product name to an example and finish the list?"

"The examples show typical versions. One of ours might work differently, and small product decisions can change the answer. For each product, write down what the end customer can do and what comes back, and classify from that."

Mara did so for all three: describe any code and receive it, send any prompt and receive Claude's response, instruct an agent and receive its output. She marked each one promptable.